An operations lead wants Claude Desktop's SSH sessions switched off for now. She sets an empty list in one of the organization's admin settings sources, yet developers still connect to a few servers.

```json
{
  "sshHostAllowlist": []
}
```

Normally an empty `sshHostAllowlist` array, the managed setting that limits hosts for Desktop SSH sessions, turns those sessions off. The likely cause here is another key. When `managedSourcesBehavior` is set to `"merge"` in the highest-ranked source, Desktop combines the `sshHostAllowlist` lists from every admin source, and it can allow a host that matches only one of them. Her empty array contributes nothing to the combined list, so SSH sessions can stay on for whatever hosts another source names.

She should check the highest-ranked source for `"merge"`, then review the `sshHostAllowlist` value in each admin source for hosts that are still listed.